**`/contact_center/consumer_routing_profiles`**

`/contact_center/consumer_routing_profiles` is the collection path for consumer routing profiles in the Zoom Contact Center API, one of two profile types in the Routing Profiles tag. GET lists the profiles and POST creates one. A single profile is addressed by `{consumerRoutingProfileId}` and can be read, updated or deleted. The partner-built Zoom plugin in anthropics/knowledge-work-plugins shows these calls:

```
GET    /contact_center/consumer_routing_profiles
POST   /contact_center/consumer_routing_profiles
GET    /contact_center/consumer_routing_profiles/{consumerRoutingProfileId}
PATCH  /contact_center/consumer_routing_profiles/{consumerRoutingProfileId}
DELETE /contact_center/consumer_routing_profiles/{consumerRoutingProfileId}
```